**Troubleshooting External Storage errors in the Anthropic Terraform provider**

External Storage is a bucket in an organization's own cloud account to which Anthropic writes inference data from attached workspaces. The Anthropic Terraform provider, in public beta, names it `anthropic_beta_external_storage`. Each case below pairs a symptom with its documented explanation.

**The API returns a 404.** This is the response when Anthropic has not enabled External Storage for the organization. Note also that `anthropic_beta_external_storage` needs an organization-level credential.

**An apply fails and lists failed checks.** Creating the storage also activates it, and Anthropic checks the bucket during activation. A failed check makes the apply fail and display which checks did not pass. Expect the next apply to replace the storage.

**A destroy fails with a message from the API.** Storage that is in use cannot be deleted, because the API refuses the request. The same failure appears for a change that replaces the storage. Terraform does not drop the storage in either case and keeps it in its state.

**A refused delete happened while the storage was `draining`.** Check `status.draining.removal_started`. On draining storage, a refused delete can start a removal that cannot be undone, and this attribute is true once that has happened. The storage can no longer be attached, and running another destroy finishes the removal.